The owner of a pet grooming salon wants Claude to look up appointments in her booking app, and nothing more. Three tools on the Zapier MCP server handle finding the app, switching on an action and removing extras, as described in the Zapier reference of the build-connector skill in Anthropic's Small Business plugin.

`discover_zapier_actions` searches Zapier's app catalog, taking `app` as a free-text query, and returns the `selected_api` value, which must be used verbatim. `enable_zapier_action` turns on an action for the app using that `selected_api`. `disable_zapier_action` removes an action and is the trim step after every enable. The trim matters because enabling one action can switch on a related bundle. After trimming, the groomer's list of enabled actions matches the lookup she approved.